**Q: I got `claude_tag_writes_not_enabled` on an update. This looks like it's about our organization rather than my API key's scope. Am I reading it correctly?**

You are. The beta Claude Tag API returns HTTP 403 with the error code `claude_tag_writes_not_enabled` when changes through the Claude Tag API are not enabled for the organization. The cause it names is the organization's state.

A key that is missing its scope produces a different 403, `api_key_scope_missing`, which applies when the key lacks `write:claude_tag` for a change or `read:claude_tag` for a read. Since the two errors share a status, tell them apart by `error_code`. The details for yours have the type `BetaClaudeTagWritesNotEnabledErrorDetails` and contain only that code.